**Slack's own ID: the letter, character and length tests**

Slack's own ID, whether passed as a query parameter or under `slack` in a request body, causes a `400` from the Claude Tag API when it fails any of three tests. It fails on first letter when it starts with the wrong one, as API-issued `slch_` and `slws_` IDs do. It fails on characters when anything besides capital letters and digits follows that first letter. It fails on length past 32 characters. The Claude Tag API is in beta for Claude Enterprise organizations.